A designer is making a poster for a coding session in which AI agents dig for gems in a well-known block-building game, and he is about to write "official event" across the top. The README for Agent Battle, the Claude Managed Agents workshop in Anthropic's `cwc-workshops` repository where Claude drives a Minecraft bot, rules that wording out. It says plainly: "Not an official Minecraft event."

It adds that Anthropic is not affiliated with, endorsed by, or sponsored by Microsoft / Mojang, and that the Minecraft trademarks, characters and game are the property of Microsoft / Mojang. An accurate poster can therefore call Agent Battle a workshop on Claude Managed Agents that uses Minecraft, but it should not suggest that Microsoft or Mojang backs or sponsors it.